A managed-care negotiator reads an answer about termination notice periods and asks whether any supporting quote could have been made up. In the contracts skill of Anthropic's Claude for Healthcare plugin, exact citations are verified against `documents.content`, the stored document text, at insert time by schema triggers, and citations are immutable after insert. For that reason the skill's README says a fabricated verbatim quote structurally cannot exist. There is one narrow exception. `judged` citations cover non-contiguous evidence such as table cells, and they are model-attested with a recorded audit reference rather than substring-verified. To tell the two apart, the negotiator can check `citations.kind`, which records the kind of each citation; the run's citations stay queryable in the database through the `sql` tool.